**Python: what's the call to remove a ZDR eligibility mark from a user profile?**

*Traffic for this customer is already off zero data retention. Need the code.*

Update the Claude Platform user profile with the beta you used for marking, `platform-efs-attestation-2026-11-05`, and set `efs_edc_20261119` to `null`, which is `None` in the Python SDK. Replace the profile ID with your own:

```python
client = anthropic.Anthropic()

profile = client.beta.user_profiles.update(
    "uprof_011CZkZCu8hGbp5mYRQgUmz9",
    policy_attestations={"efs_edc_20261119": None},
    betas=["platform-efs-attestation-2026-11-05"],
)

print(profile.policy_attestations)
```

In the response, `efs_edc_20261119` is gone from `policy_attestations`. You were right to stop the zero data retention (ZDR) traffic first, because removing the mark wouldn't have done it. Keep the mark if this end customer also has Enterprise Frontier Safeguards through you.